**Q: How does Claude, using the QuickDesign skill, decide between reference audio and text-to-speech? Is TTS ever the right choice?**

It goes by what the user asks for. The QuickDesign skill tells Claude that phrases like "voice continuity", "same voice" or "use this audio as reference" should point to `--reference-audio`, not TTS. That CLI flag passes an audio clip to Seedance 2.0 R2V (reference-to-video) as a voice reference. TTS still has a place: the skill reserves TTS + voice-clone + lipsync for cases where the user explicitly wants a scripted voice, such as dubbing a custom voice over Seedance video. Keeping a character's voice consistent from segment to segment is not one of those cases.